"When my scripts stop reaching GitHub, I never know where to look," says Dele, who builds tools for a small game studio. The tool might be missing, the login might have failed, or he might have used up his allowed API requests.

The GitHub CLI Health Check plugin in the Claude marketplace includes one skill, named github-cli-health-check, that covers these suspects. It runs a health check of the GitHub CLI (`gh`) that does the following:

- verifies that `gh` is installed
- verifies authentication
- lists repos
- checks the API rate limit

The listing calls the skill "Runtime-aware," meaning that it adapts to where it is running. On the cloud Routine path, where the plugin runs as a Claude Code cloud Routine, it uses native `gh`. The plugin's other path is a Cowork scheduled task via Desktop Commander, which uses the Mac host's `gh`.